The mid-conversation effort message is a Claude API system message with empty content and an `output_config` field:

```
{"role": "system", "content": [], "output_config": {"effort": ...}}
```

Added to `messages[]` with the desired effort value filled in, it changes effort from inside the conversation and preserves the prompt cache. A change to the top-level `effort` setting would invalidate the messages cache. This form is in beta, requires the header `mid-conversation-output-config-2026-07-01`, and works only on supported models such as Claude Fable 5.1 and Claude Opus 5.5.